The runtime phase of the REST API + Webhooks pattern in the Zoom plugin for Claude has three steps. First, `GET /meetings/{meetingId}` returns meeting details such as topic, `join_url` and host. The plugin's guide makes that call like this:

```javascript
const response = await axios.get(
  `https://api.zoom.us/v2/meetings/${meetingId}`,
  { headers: { 'Authorization': `Bearer ${token}` } }
);
```

Second, the backend stores the meeting ID so it remembers which meetings to track. Third, Zoom sends events for all meetings to the handler (`POST /webhooks/zoom` in the guide's flow), which filters them by meeting ID and processes started, ended and participant events.